**The run is over, so why isn't the session idle?**

A developer sees a dynamic workflow run finish in a Claude Managed Agents session (beta) and expects the session to go quiet. Usually it keeps reporting `running`, because the agent still has to respond to the message telling it that the run ended, called the run's ending notice. Client code shouldn't treat that order as guaranteed. The notice can be held by an interrupt or by the budget, and the session can go idle ahead of the agent's turn with `requires_action` or with `retries_exhausted`.